Add Federation Rule Workspace and List Federation Rule Workspaces are Claude API endpoints that share a path beneath a single federation rule.

```
POST /v1/organizations/federation_rules/{federation_rule_id}/workspaces
GET /v1/organizations/federation_rules/{federation_rule_id}/workspaces
```

A **POST** request adds a workspace to the rule identified by `{federation_rule_id}`, while a **GET** request lists that rule's workspaces. Both require an OAuth access token with the `org:admin` scope, and Admin API keys are not accepted.